Cloud platform detection is built into `/claude-api migrate`, the `claude-api` Agent Skill subcommand that upgrades a codebase to a newer Claude model. It has two effects on the edits. Model ID formats that are specific to a platform are preserved, such as the `anthropic.` prefix on Amazon Bedrock. Changes that concern features unavailable on partner-operated platforms are skipped.